**Q: Does initiating-coverage dump all of a public company's historical data onto one big sheet? That's what I assumed.**

It does not. For a public company, Step 1 of Task 2 in the initiating-coverage skill (equity-research plugin, Anthropic's anthropics/financial-services repository) creates a workbook with five sheets, using this file name pattern:

```
[Company]_Historical_Financials_[Date].xlsx
```

The sheets, in order, are "Historical Income Statement", "Historical Cash Flow", "Historical Balance Sheet", "Historical Metrics" and "Notes". The first three hold the financial statements, with all line items extracted for 3-5 years. The fourth holds metrics calculated from those statements, and the fifth documents sources and notes. This file is the foundation for the projection model.